A wedding photographer has rebranded and opened a new Pinterest account. She wants to unlink the old account, link the new one, and find out how many posts she can make each month. An error message from her last attempt also needs explaining.

All of this falls to connect-pinterest, a component of the MakeBox for Pinterest plugin for Claude. According to the plugin's listing, connect-pinterest checks the MakeBox for Pinterest account and connects or disconnects Pinterest accounts. It also explains plans, the monthly Pin allowance and errors. In the photographer's case, the old account is disconnected and the new one is connected through this component. The same component is where she asks what her plan is, what the monthly Pin allowance means for her posting, and what the error message indicates.